**Reissuing an old plugin build as a fresh version**

*Does Anthropic alter the zip when I download it? I'd like to send last quarter's files back up as a new version.*

The Claude Enterprise Plugins API serves an archive exactly as stored. For an organization-owned plugin in a `manual` marketplace, the downloaded file can be uploaded unchanged, provided it meets the current upload requirements. In Python, with the `write:plugins` scope:

```python
client = anthropic.Anthropic()
plugin_id = "plugin_01Hq3vX8kZcN2mB7pR4tY9wL"
version_id = "pluginver_01Km7tL4pR9xF5sU2zV3jP6q"

with open(f"{plugin_id}_{version_id}.zip", "rb") as archive:
    version = client.organization.plugins.versions.create(
        plugin_id,
        files=[archive],
    )
```

A plugin in a marketplace synchronized from Git returns `400` for this upload, and a member-owned plugin returns `403`. If the plugin is pinned, the new version is stored but not served until someone chooses it.